What can a developer do when the machine running Claude API commands has no browser? `ant auth login` opens a browser-based OAuth flow, but the `ant` CLI supports more than that one method. Its authentication options cover browserless hosts and developers who simply prefer a different method. They include an API key, Google Cloud credentials for Claude Models on Google Cloud (Anthropic managed), and Workload Identity Federation.